**Debugging a session under limited networking: search results look thin with no complaint, yet fetching fails loudly. Same cause?**

It can be the same cause. In a Claude Managed Agents cloud environment with `limited` networking (beta header `managed-agents-2026-04-01`), the environment's `allowed_hosts` list applies to both web tools, but they respond differently at runtime to a host it doesn't match.

`web_search` omits results from such hosts, so those results simply never appear. `web_fetch` returns a `url_not_allowed` error result when asked for a URL on one of them.

Check whether the host you expected is matched by `allowed_hosts`. An entry there matches one exact host unless it starts with `*.`.